Code that already assembles streamed tool input from the Claude API, appending each `partial_json` string from `input_json_delta` events and parsing at `content_block_stop`, keeps listening to the same events when server-side buffering is switched off. The pieces still join into the complete tool input, although the parse needs a guard because nothing was validated. That unbuffered mode is fine-grained tool streaming.